Leadership wants evidence from other companies before funding a wider launch of Claude Cowork, and Renee, a program manager, has to put it on a slide by Friday.

Claude Academy's "Set up and govern Cowork" page links four customer guides she can draw on. One describes how Jamf reached 89% active usage in eight weeks with Claude Enterprise in AWS Marketplace, which gives her an adoption figure along with its conditions. Another explains how a $2 billion venture fund made Claude Cowork its shared firm infrastructure. A third shows how Zapier's marketing and engineering teams use Claude Cowork to delegate real work. The fourth features HubSpot product and marketing leaders on scaling Claude Cowork.

If she quotes the 89% number, she should attribute it to Jamf, the eight-week period, and Claude Enterprise in AWS Marketplace.